**Confirming which headers a command really sent**

Suppose a call to a beta Claude API resource behaves unexpectedly and the question is which `anthropic-beta` header went out. The `ant` CLI can show the complete HTTP request along with the complete response, both written to stderr. Turning this on takes one global flag, `--debug`, added to the command being investigated.

```bash
ant beta:agents retrieve --agent-id agent_01... --debug
```